**The "Now using credits" notification**

"Now using credits" is the message Claude shows a paid plan subscriber (Pro, Max, or Ultra) once a request has gone through on usage credits, the pay-as-you-go balance for work beyond included limits. It replaces an earlier notification that appears when the session limit or a weekly limit is approaching. That earlier warning may still be visible at the moment of the switch, which can look like a cutoff. With usage credits enabled and funds available, the next request succeeds.